On Monday a purchasing agent at a machine shop read and approved three cover emails for a castings package. On Wednesday he thinks of a fourth foundry, and one of the original three needs a reminder. He assumes Monday's approval takes care of both.

It does not under the send gate of the `supplier-quote-request` skill in Claude for Manufacturing. A yes covers the drafts that were shown, to the suppliers they were addressed to. It leaves out a supplier added afterwards and a chase that has not been drafted yet. The plugin's general rule is that an approval never extends to an item the user has not seen.

The gate applies to every email to a supplier: the package cover, a chase, a restatement request, and an award or regret note. Each one is a draft, and the buyer sends it from his own mailbox.